# Help desk answers: changes users notice in the Claude Office add-ins

IT admins can turn off parts of Claude for Excel, PowerPoint, Word, and Outlook by listing slugs in the `disabled_features` configuration key. These answers link common user reports to the slug that produces them.

**"I can't upload or edit a skill."** This matches `skills.authoring`, which blocks creating, editing, and uploading skills. Skills provisioned by an admin keep running.

**"I was put back in Ask before edits."** With `permission_mode.accept_all_edits`, people in "Accept all edits" or "Skip all permissions" return to "Ask before edits" and can't enable either mode. Their previous mode stays saved on the device and resumes if the admin removes the slug, or for a user or file outside the setting. Their connector "Always allow" choices and Outlook's "Always allow mailbox search" do not change.

**"The Dangerously always allow button is gone."** That is `permission_mode.dangerously_always_allow`. The button is what switches someone to the mode labeled "Skip all permissions". Anyone who was in that mode now has "Accept all edits".

**"Claude doesn't reopen with my new files."** In Excel, PowerPoint, and Word, `auto_open.default_on` stops the add-in from marking a file with the `Office.AutoShowTaskpaneWithDocument` setting when a user opens Claude in it. Only the default changed. In the add-in's settings, under **Auto-open Claude**, turn on **In files where you've opened Claude** for your own files, or **In this file** for one. An earlier choice made with the first option still holds on that device.

**"An older file keeps opening Claude."** It was marked before the change. Open it, switch off **In this file**, and save it.